**A cooking game that rebuilds its answer format every turn**

In a restaurant-management game, Claude Sonnet 5.6 plays a rival chef and replies in JSON. To stop the chef from using ingredients that are out of stock, the developer regenerates the JSON output schema (the description of the required reply shape) each turn, listing only what is in the pantry. Once beta testers arrive, calls fail with `schema_compilation_rate_limit_exceeded`.

The code means the organization has exhausted its share of time for compiling JSON output schemas. This limit applies on Claude Opus 5.6 and Claude Sonnet 5.6, and the Claude API reports it as HTTP 429; Amazon Bedrock and Vertex AI report a 529.

There are two remedies: retry later, or send fewer different schemas. The game can keep one fixed schema and move the pantry list into the prompt. On Bedrock or Vertex AI, with HIPAA readiness, or with a customer-managed encryption key, even one schema hits the limit more readily, so requests should go out more slowly.